Every Monday, Aisha, an identity engineer at an insurer on Claude Enterprise, compares the company's Google directory with Claude's member list and adds whoever is missing. Google sign-in to Claude already works, and she wants the accounts to arrive automatically too.

SCIM auto-provisioning from Google Workspace does this on Enterprise plans and eligible Console organizations; Team plans use JIT provisioning instead. To turn it on:

1. In the Claude app's settings in Google Admin, open the Autoprovisioning section and click "Configure autoprovisioning." This may first need enabling in Google Workspace admin settings.
2. Enter the Endpoint URL and Access token from the WorkOS setup flow in the Claude organization's settings.
3. Map the `primaryEmail` attribute to the Claude email field.
4. Enable provisioning and save.

SAML sign-in must use `primaryEmail` as well. Afterward, Aisha checks that provisioned people appear in the member list.